API version `2026-10-21` is the point from which the Claude Messages API rejects `temperature`, `top_p` and `top_k` on every model: sending any one of them returns a 400 error. Earlier API versions are not a reliable way around this, since Claude 4.7 and later models and Claude Mythos Preview can return a 400 error for those parameters there too. Requests should omit all three and guide Claude with prompting.